A craft brewery's planning tool needs an agent that builds batch-cost spreadsheets and also applies the brewery's own method for scaling recipes. The developer is unsure whether both abilities are configured the same way.

Claude Managed Agents handles both with skills, which are reusable, filesystem-based resources that load on demand. There are two types. Pre-built Anthropic skills are referenced by name, so spreadsheet work uses `xlsx`. Custom skills are ones your organization creates through the Skills API; they are referenced by the `skill_id` from that API, plus an optional `version` that defaults to `"latest"`. The scaling method belongs in a custom skill.

Both go into the agent's `skills` array, shown here with the Python SDK:

```python
agent = client.beta.agents.create(
    name="Batch Planner",
    model="claude-opus-5-6",
    system="You plan brewery batches.",
    skills=[
        {"type": "anthropic", "skill_id": "xlsx"},
        {"type": "custom", "skill_id": "skill_abc123", "version": "latest"},
    ]
)
```